One of Kenji's phone cases has slowed down on Amazon. He cannot tell whether fewer shoppers are viewing it or whether the same number are viewing and fewer are buying, and he may want to edit the listing once he knows.

The `amazon-seller-central` skill in the Windsor.ai for E-commerce plugin for Claude covers this. It analyzes Amazon Seller Central sales and updates listings through Windsor.ai. Its description says that it is used when someone asks about Amazon sales, orders, units, revenue, sessions or conversion by ASIN or SKU, or inventory. ASIN and SKU are product identifiers, so Kenji can narrow the question to that single case. Sessions speak to his first theory and conversion to his second. Since updating listings is part of the same skill, the edit he has in mind also falls within it.